**Trimming our key inventory**

*Q: Our template creates two keys for a Claude Platform workspace with customer-owned storage. Looks like duplication to me. OK to collapse them into one?*

Keep both. A workspace that combines customer-owned storage with a customer-managed key has two separate keys, and the same key must not fill both roles.

- **Your bucket's key** is created with the bucket, when you create the bucket and roles. It encrypts the bucket.
- **Your customer-managed key** is created in your key management service (AWS KMS, Google Cloud KMS, or Azure Key Vault). It encrypts your data, and it's the key you attach to the workspace.

Check which key you're selecting at attachment time, because an attached key can't be detached or replaced with a different one.